**I assumed RocketReach in Claude was purely a sales tool. Is that so, or would a recruiter get anything from it?**

That assumption is too narrow, because recruiting is one of its listed uses. The RocketReach connector for Claude can source candidates by title, skills, experience, education and location. A recruiter could describe a role in those terms and look for matching people without leaving the Claude conversation. RocketReach's Claude marketplace listing places recruiting next to sales prospecting, lead generation, enrichment and research as the work the service supports, and it says the search covers 700M+ professional profiles.